**Which attempt does `usage.inference_geo` refer to when two models share a stream?**

*Short version: streamed request, Claude API, server-side fallback beta, one model started and another finished.*

It refers to the attempt that opened the stream. `usage.inference_geo`, `usage.service_tier` and `usage.speed` all come from the `message_start` event.

After a refusal partway through, `message_start` belongs to the requested model, so those three values describe that attempt rather than the fallback model that completed the reply. After a refusal before any output, `message_start` names the fallback model, since the first event waits for its attempt to start. If you log these fields beside the answering model's name, label them as properties of the opening attempt, and take the name from the last `fallback` block's `to.model`.